**Briefing for Search Merchandising Teams: Loomi Connect**

**The plugin.** Loomi Connect is listed in the Claude marketplace, which presents it as Bloomreach's layer for exposing commerce intelligence, marketing, analytics, and search. It gives Claude a way to work in a user's Bloomreach Search account as well as in their Bloomreach Marketing account.

**What Claude can change in Search.** The plugin's write tools can create Search ranking rules and A/B experiments, and they can update existing ones.

**The warning that matters most.** Search merchandising writes "change live search configuration immediately for site visitors." A team member who has seen Loomi Connect save a Marketing campaign or scenario as a draft should not expect the same here, because a Search merchandising write reaches the live configuration straight away.

**Tools to recognize.** Several tool names refer to performance: `get_discovery_brand_performance`, `get_discovery_category_performance` and `get_discovery_category_performance_table`. One refers to experiment reporting, `get_discovery_experiment_report`. Two more name rules and customizations, `get_discovery_media_rule` and `get_discovery_multi_slot_customizations`. The set also includes `get_discovery_api_requests` and `get_autosuggest_results`.

**Practical consequence.** Since a merchandising write through Loomi Connect affects site visitors as soon as it happens, any review of a proposed ranking rule has to come before Claude is asked to create or update it.